**Q: Got a `desktop_local_policy_check_failed` event from Claude Desktop. How do I tell what kind of session triggered it, and which one?**

Two attributes answer that. Claude Desktop (5.1231.0 or later) sends this event to your collector when Claude Code's managed settings on a device replace your policy and lack one of its limits.

- **`tab`** is `code` for a Code session, or `cowork` for a session in the Claude tab. The Claude tab value is `cowork`, so filter on that word.
- **`session_id`** is Claude Desktop's ID for the session that got the answer from Claude Code about whether it applies your policy values.

You receive the event only if `otlpEndpoint` is set and `otlpDesktopLogLevel` isn't `off`.